**Letting users watch a long answer take shape**

A long reply from an agent in Claude Managed Agents can be displayed piece by piece while it is arriving. A Go application asks for the pieces when it opens the stream, feeds all events to an SDK helper, and reads the assembled text whenever an `event_delta` comes in. No string joining is left to the application. The feature is called live previews, and its beta Go helper is `anthropic.BetaManagedAgentsEventAccumulator`.

```go
// when opening the stream
EventDeltas: []anthropic.BetaManagedAgentsDeltaType{"agent.message"}

// before the loop
var acc anthropic.BetaManagedAgentsEventAccumulator

// for every event
acc.Accumulate(event)

// for an event_delta
acc.AgentMessageText(event.EventID)
```